Between classes, a civil rights clinic professor has ten minutes. He wants to clear one student memo he has already read and send another draft back with a comment.

His clinic uses the "formal review queue" supervision style in Anthropic's Claude for Law School Clinics plugin (legal-clinic), so the supervisor-review-queue skill, which holds student work for his approval, is active. Run with no arguments, it shows what is waiting, by urgency and by student:

```
/legal-clinic:supervisor-review-queue
```

It accepts `--approve ID`, `--return ID 'note'` or `--edit ID`, where ID is a queue entry's id. He approves the memo and returns the draft like this:

```
/legal-clinic:supervisor-review-queue --approve Q-003
```

```
/legal-clinic:supervisor-review-queue --return Q-004 "Check the service requirement — local rules changed"
```

Had he wanted to fix the text himself before approving, he would have used `--edit` with the item's ID.